**The batch contract shared with computer use**

The batch contract, the rules for answering several calls in one turn, is inherited by Claude's browser use tool (`browser_toolset_20260801`) from the computer use tool. One inherited rule is a `tool_result` for every `tool_use` in the next `user` message. Two points differ: the halt text, which for the browser is `Not executed: an earlier action in this turn failed.`, and what a successful result's `content` holds. The `cache_control` entry among the computer use tool's parameters defines where cache breakpoints inside a batch take effect.